Fatima coordinates weekend on-call for a retail website. Her engineers glance at the alerting dashboard between errands and try to remember what it looked like earlier. She wants the exact wording for a Slack request that does the comparing for them.

Claude Tag handles this as a standing watch, set up as a routine that posts only changes. She pastes this in the channel that receives the alerts:

```text
@Claude every two hours, check the alerting dashboard against its last state. For anything new, post when it started, what changed around then, and what to look at first.
```

The first sentence sets the scheduled comparison, and the second defines the investigation for anything new. Checks that find no change produce no post. The channel needs a Monitoring connection, such as Datadog, Sentry or PagerDuty.